Six months after an agricultural-advice startup connected a farming cooperative's own storage bucket on Claude Platform, the cooperative asks whether bringing its own encryption key would also cover the earlier months, and whether the key on its bucket already counts.

Both answers are no. With Enterprise Frontier Safeguards (EFS), where a customer can hold its own Amazon S3 or Google Cloud Storage bucket, a customer-held key is an optional extra. It is separate from the bucket's key, and it protects only data written after the key takes effect. Anything written before that moment falls outside it.

The cooperative can keep its bucket with no such key. If it wants one, the startup first checks its organization's access to customer-managed keys and, during the beta, talks to its Anthropic account team before registering the key.